A database administrator remembers a conversation about moving systems in the spring and types a long, precise phrase that turns up almost nothing. She wants to see how such a phrase could be loosened step by step.

The enterprise-search plugin's search-strategy skill, in the GitHub repository anthropics/knowledge-work-plugins, shows Claude a sample progression for query broadening, the technique it prescribes when initial queries return too few results:

```
Original: "PostgreSQL migration Q2 timeline decision"
Broader:  "PostgreSQL migration"
Broader:  "database migration"
Broadest: "migration"
```

The first step drops "Q2 timeline decision" and keeps the product and the topic. The second replaces "PostgreSQL" with the general word "database". The broadest form is the single term "migration". Each version is less restrictive than the previous one, so it can match messages and documents that did not use her exact words.